**Q: What values can I read back from `anthropic_beta_rbac_group_member`? Need the member's email and the time they were added.**

Both are available. The `anthropic_beta_rbac_group_member` resource, which records a User's membership in an RBAC Group in the public beta Anthropic Terraform provider, exposes three read-only attributes. All three are Strings:

- `created_at` is an RFC 3339 timestamp of when the User was added to the RBAC Group.
- `email` is the email of the User.
- `id` is the ID of the User.

For your case, `email` gives the member's address and `created_at` gives the time of addition. Because these attributes are read-only, you don't set them in the configuration. The arguments you do set are the required `rbac_group_id` and `user_id`.